After moving her reporting tool from a laptop to a headless server, an operations engineer finds that it hangs on its first call to a Model Context Protocol (MCP) server. On the laptop, a browser window used to open and she signed in. The new machine has no screen and no person in front of it.

The cause lies in the standard MCP authorization flow, which depends on a user approving access interactively: a browser opens, the user logs in, and the user grants permission. That design serves humans well but breaks down when no user is present. The MCP OAuth Client Credentials extension (`io.modelcontextprotocol/oauth-client-credentials`) solves this problem. It lets the reporting tool authenticate with credentials that belong to the application, so it gets an access token without a browser or a login.